**The thinking blocks in my Claude conversation now just hold little status lines. Should I strip that text out before sending the history back?**

Leave the blocks as they are. When you use thinking titles on the Claude Messages API (beta header `thinking-display-titles-2026-12-01`, streamed request, `thinking.display` set to `"titles"`), the short status lines replace the summary inside each thinking block. The block still works like any other `thinking` block.

Send it back unchanged, following the same rules that govern returning thinking blocks in general. Titles call for no special handling here, so don't delete, trim or rewrite the title text in the blocks that you return to the API.